# Who does what: back end, channel and sandbox in Linked billing

When an agent runs in a sandbox on a customer's OAuth access token, three parts share the work of keeping that token current. This applies to Linked billing, part of Claude Platform OAuth, which is a Beta Service.

**The back end** refreshes the customer's tokens, keeps them in a secret store that only the refreshing service can read, and sends each new access token toward the sandbox.

**The channel** carries that token from the back end to code in the sandbox. The developer builds it.

**The receiving code** lives inside the sandbox and runs as the agent's user. Its job is to turn each delivered token into a credentials file. In Python:

```python
import json
import os
import tempfile
from pathlib import Path


def write_credentials_file(
    config_dir: Path, profile: str, token: str, expires_at: int
) -> None:
    """Run this in the sandbox, as the agent's user."""
    credentials_dir = config_dir / "credentials"
    credentials_dir.mkdir(mode=0o700, parents=True, exist_ok=True)
    body = {"type": "oauth_token", "access_token": token, "expires_at": expires_at}
    handle, temporary_path = tempfile.mkstemp(dir=credentials_dir)  # mode 0600
    with os.fdopen(handle, "w") as temporary_file:
        json.dump(body, temporary_file)
    os.replace(temporary_path, credentials_dir / f"{profile}.json")
```

The function meets two separate needs. Secrecy comes from the modes: `0700` on the `credentials` directory and `0600` on the file that `tempfile.mkstemp` creates. They matter because anyone who holds an access token can bill that customer until it expires. Consistency comes from the order of operations: the JSON is written completely to a temporary file in the same directory, and only then does `os.replace` move it onto `{profile}.json`, so the agent never reads half a file.

The file holds three fields: `type`, `access_token` and `expires_at`. The refresh token is not among them.